**Questions and answers about the Netlify plugin in the Claude marketplace**

*I host a couple of sites on Netlify and I'm new to Claude add-ons. Is there something that connects the two, and what is it for?*

Yes. The Claude marketplace lists a Netlify plugin at claude.com/marketplace/plugins/netlify. Its one-line summary reads "Create, deploy, manage, and secure websites on Netlify." Those four verbs set out its scope: making a site, publishing it, running it afterwards and protecting it. The listing page carries an option labeled "Add to Claude", which opens in a new tab. Beneath the summary, the page gives a longer description of the plugin and a list of the tools that it provides.

*My understanding is that the Netlify plugin for Claude only pushes deployments. Is that right?*

No, the plugin's Claude marketplace listing claims a wider reach than deployment. It tells users: "You'll be able to control all aspects of your site from creating secrets to enforcing access controls to aggregating your form submissions." Three specific jobs are named in that sentence. One is creating secrets, another is enforcing access controls, and the third is gathering up the submissions from a site's forms. The listing presents these as points along a range that covers "all aspects" of a Netlify site, and deployment sits alongside creating and managing websites in its description.

*Is the Netlify plugin pitched as full Netlify access through an AI agent?*

That is how the Claude marketplace listing puts it. The description of the Netlify plugin ends with the line "The full power of the Netlify platform available from your AI agent." This is the listing's own characterization, and it makes two points: the scope claimed is the Netlify platform in full, and the place a user reaches it from is their AI agent. The line follows the listing's statements that users can create, deploy and manage websites on Netlify and control all aspects of their site.

*I like to know exactly what a plugin exposes before adding it. Which tools come with the Netlify one, and how many are there?*

The Netlify plugin in the Claude marketplace provides six tools, which its listing names as follows:

- `netlify-coding-rules`
- `netlify-user-services`
- `netlify-deploy-services`
- `netlify-team-services`
- `netlify-project-services`
- `netlify-extension-services`

Every name begins with the prefix `netlify-`. Five of the six end in `-services`, and the words in the middle are user, deploy, team, project and extension. The exception to that pattern is `netlify-coding-rules`, which appears first in the list. These six names appear under the "Tools" heading on the plugin's page at claude.com/marketplace/plugins/netlify.